# Reference: which model runs each built-in Claude Code subagent

Claude Code's built-in subagents are assistants to which Claude delegates work. They do not all use the model of the parent conversation, meaning the conversation that starts them.

| Subagent | Job | Model |
| :- | :- | :- |
| Explore | Code search and file discovery | Parent's model, with a Fable exception |
| Plan | Designing implementation plans during plan mode | Parent's model, unless you set `CLAUDE_CODE_SUBAGENT_MODEL` and force it onto every subagent |
| general-purpose | Complex research, multi-step operations, code modifications | Parent's model by default, following the model order |
| statusline-setup | Configuring your status line when you run `/statusline` | Sonnet |
| claude-code-guide | Answering questions about Claude Code features | Haiku, with fallbacks |
| web-fetch | Reading web pages, in sessions that use this subagent | Haiku, or the starting conversation's model when it can't use Haiku |

**The Fable exception.** If the parent runs Fable, the connection decides Explore's model. Explore stays on Fable on Amazon Bedrock, Google Cloud's Agent Platform, Microsoft Foundry, Claude Platform on AWS, or a Claude apps gateway. It moves to whichever Opus model the `opus` alias resolves to when you connect with a Claude subscription, an Anthropic Console account, or an LLM gateway reached through `ANTHROPIC_BASE_URL`.

**The claude-code-guide fallbacks.** The agent can switch models when two conditions hold: the default Haiku isn't available in your cloud provider account or LLM gateway, and you haven't pinned one. It can then take the value of `CLAUDE_CODE_SUBAGENT_MODEL`, or else your conversation's model.

Tools differ as well. Plan has Bash and MCP tools but not Edit, Write, or NotebookEdit, while general-purpose has every tool available to subagents.